Roughly 555k words, or about 2.5M Unicode characters, is what a million tokens amounts to on Claude's current tokenizer, first introduced with Claude Opus 4.7. A developer who remembers a figure near 750k words is recalling the estimate for models that came before it. These approximations help when judging how much text a window of 1M tokens represents, and 1M tokens is the context window of Claude Sonnet 5.